To point a TRES Finance rollup rule at an asset, join the lowercase platform name and an identifier with an underscore: `<platform_lowercase>_<identifier>`. USDC, an ERC-20 identified by its address, becomes `ethereum_0xa0b86991c6218b36c1d19d4a2e9eb0ce3606eb48`, while native tokens become `ethereum_native`, `base_native` or `solana_native`. A lookup query filters on `key_In`:

```graphql
query AssetKeys { asset(key_In: ["ethereum_native"]) { results { key identifier platform symbol name parentPlatform } } }
```

The resulting string is the asset key, and it goes in the rule's `assetId` field, as set out in tres-rollup-rules, the TRES Finance plugin skill for Claude Code that proposes rules aggregating sub-transactions.